A yoga instructor's paid class videos have been re-uploaded to YouTube by someone else. With a removal request drafted, she asks whether Claude will now file it for her.

Under the takedown skill in the ip-legal plugin of `anthropics/claude-for-legal`, filing stays with her. The skill produces only the content of the DMCA takedown notice, and the user submits it through the provider's own path.

The skill notes that most service providers publish a preferred form or a web intake for takedowns. Its examples are YouTube's Content ID / Copyright webform, the Twitter / X copyright report, and GitHub's DMCA repo. It tells Claude to note in the output which intake path is expected for the named service provider, so her draft would say where a YouTube notice goes. The draft is meant for attorney review before any submission.